Flexibility is the quality Dominic Elm singled out after a long stretch of building agents for Bolt. Elm, Founding Engineer at StackBlitz, said the platform's current shape "just allows you to build almost any workflow." He was describing the Claude Agent SDK, the toolkit for creating agents on top of Claude Code, to which StackBlitz committed fully as one of its earliest adopting teams.